**Where do my local server's debug prints end up when I run it through the MCP Inspector?**

If it's a stdio server and the prints go to `stderr`, look in the Console tab of the MCP Inspector web client. That tab displays the `stderr` stream of the connected stdio server process, which is where most stdio servers write their own diagnostics. For example, launch with an ad-hoc stdio server:

```bash
npx @modelcontextprotocol/inspector node build/index.js
```

Once connected, what that process writes to `stderr` appears in Console. The two neighboring tabs show other things: Protocol holds the JSON-RPC transcript, and Network holds HTTP detail for SSE and Streamable HTTP servers.